Developers who want an AI model to edit files and run commands directly in their environment can work with Fable 5.1 from the terminal. Anthropic says the model arrives there with deep awareness of the codebase, and it presents this way of working as agentic coding. The product that puts Fable 5.1 in the terminal is Claude Code, as described on Anthropic's coding solutions page at claude.com/solutions/coding.